# Ticket reply: "Can we archive the stalled research sessions and their memory store?"

**Request.** Several Claude Managed Agents sessions are paused with `budget_reached`. The requester proposes archiving them, along with the production memory store they write to, and restoring everything next quarter.

**Reply.** Please hold off, because the restore step does not exist. Managed Agents has no unarchive for any resource.

The sessions are paused, and they can be brought back. `budget_reached` means a session stopped at its budget, and in that state it accepts only settle events (events that resolve something pending), so new instructions will not restart it. To resume one, change its budget or remove it. If you change it, the amount is in cents: "500" is $5.

Archiving would have these effects:

| Resource | After archiving |
|---|---|
| Session, vault, credential | Read-only, permanently |
| Agent, environment | Read-only, permanently; new sessions cannot reference it; existing sessions continue |
| Memory store | Writes are blocked; new sessions cannot reference it; existing sessions continue, but their writes do not reach it |

The last row matters most for this plan. Suppose we archive the store today and later resume a paused session by raising its budget. That session would carry on working, yet its writes would not land in the store, and next quarter's new sessions could not reference the store at all.

`.archive()` is not a cleanup step for a session, nor for a production agent, environment, vault or memory store. I will leave these resources as they are. If you decide that a specific one should be retired for good, name it explicitly in this ticket and I will archive that one.